**Why skipping cells in a Claude model × effort grid is usually safe**

Higher effort cost more within each Claude model tier in every row measured, and a higher tier gave better quality at equal effort in every pair measured. Across tiers, the cost bands can still overlap. Together the two patterns justify pruning part of the grid, but pruning goes wrong on a workload where quality fails to climb with tier, and a registered confirm run exists partly to detect that. The search built on these assumptions is the staircase walk.